A QA lead wants to rerun last night's multi-agent regression review from the script file the earlier run left behind. Her TypeScript Agent SDK session has a trimmed tool list, and the attempt fails with an error.

The `Workflow` tool (Agent SDK v0.3.149 and later), which runs scripts that orchestrate many subagents, offers two ways to use an existing script. `name` picks a built-in workflow or one saved in `.claude/workflows/` and resolves it to a script. `scriptPath` points to a workflow script file on disk, such as the `scriptPath` that a previous run returned. When `scriptPath` is given, it takes precedence over both `script` and `name`.

```json
{ "scriptPath": "/work/regression-review.js" }
```

Claude Code rejects `scriptPath` with an error when the session's tools don't include `Read`. Her trimmed list dropped `Read`, so she needs to add it back.